A backend developer has shipped a refund feature and wants a hand-run check written for it. He doesn't know where such checks are grouped, or whether a colleague has already written one.

The testdino-manual-tests skill in the TestDino plugin (anthropics/claude-plugins-community GitHub repository) gives Claude a preferred order for this. Once the `projectId` is known, Claude uses `list_manual_test_suites` to find the destination suite, when that is needed. Next it inspects existing cases with `list_manual_test_cases` or `get_manual_test_case`. Edits come last, through `create_manual_test_case`, `update_manual_test_case`, or `create_manual_test_suite`.

For the developer, the suite listing shows where a refund case could go, and the inspection step shows what is already written. The edit step then offers three choices: add a new case, change an existing one, or create a new suite in TestDino.